A skill can be listed in Claude Code's `/skills` view and still go unused by Claude. One explanation is wording: the skill's description may not match how the request is phrased. The other shows up as a "user-only" badge in `/skills`, which signals that Claude won't trigger the skill by itself. In that case, open the skill's frontmatter and look for this line:

```yaml
disable-model-invocation: true
```